**Q: Our repo uses the Manual trigger. I commented "@claude review", got my review, then pushed a few fixes and nothing happened. I thought that comment subscribed the PR to ongoing reviews?**

It doesn't. With the Manual trigger in Code Review for Claude Code (Team and Enterprise plans), a "@claude review" comment runs one review. Later pushes to the pull request trigger reviews automatically only after someone comments:

```
@claude review always
```

That comment starts a review and opts the PR into push-triggered reviews, which you can turn off with "@claude review stop". Post it as a top-level PR comment with the command at the start. You need write access to the repository, and the PR must be open and not a draft. Each additional review adds cost.